**Is there a Claude plugin for Facebook and Instagram advertising?**

Yes. Meta Ads Skills by PaidSync.ai is a plugin listed on the Claude marketplace, and it provides skills for Facebook and Instagram ads. It covers seven kinds of work: an account audit, a search for creative fatigue (ads that are wearing out), audience overlap (ad sets aimed at the same people), a check of the pixel and Conversions API setup, campaign build, a review of budgets and bids, and lead ads. The skills can work from Ads Manager exports or live through the PaidSync connector that comes bundled with the plugin.